A construction firm's developer already pulls member lists for its Claude organizations into a staff directory, using a Compliance Access Key that has only `read:compliance_user_data`. She reuses that key to fetch the settings in force and gets 403 Forbidden. She had also planned to query the top-level organization once and be done.

Both assumptions need changing. The Compliance API's effective organization settings endpoint, `GET /v1/compliance/organizations/{org_uuid}/settings`, requires the `read:compliance_org_data` scope, and any key lacking it receives a 403. She needs a key created with that scope.

The target has a rule too. It must be one of the organizations linked under the parent organization, because the parent itself is not a valid target. She can call `GET /v1/compliance/organizations`, which returns every organization the key covers, and request settings for each linked organization's `uuid` in turn.